Last week a product manager's teammate shared a prototype page made with Claude, and now the link is buried somewhere in a chat thread. The manager has a Claude Code session open and wants to bring that page into it, along with one he published himself.

Those pages are artifacts, and Claude Code can list them without a search through old messages:

```
/artifacts
```

The `/artifacts` command shows the artifacts he owns and the ones that are shared with him, so both the teammate's prototype and his own page are covered. From the list he has three actions for an artifact: attach it to the session, open it in his browser, or copy its link. Attaching suits today's work, and copying the link suits the stakeholder who asks for it tomorrow.

The command is available where artifacts are available, so it does not appear for every user.